Every time Kenji checks for Anthropic's messages to his university lab's organization, he prints a Google token in one window and pastes it by hand into a curl command in another. He would like the command to fetch the token itself.

The example for List Review Notices on Google Cloud (Anthropic managed) does just that. This beta endpoint lists Anthropic's compliance review notices, and the request authenticates with a bearer access token that the `gcloud` tool prints inside the header:

```bash
curl https://claude.googleapis.com/v1/projects/$ANTHROPIC_GOOGLE_CLOUD_PROJECT/locations/global/claudeOrganization/invoke/v1/compliance/review/notices \
    -H 'anthropic-version: 2026-10-21' \
    -H "Authorization: Bearer $(gcloud auth application-default print-access-token)"
```

The shell runs `gcloud auth application-default print-access-token` and places its output after `Bearer`. The header name matches the one in the `api.anthropic.com` example, but there the value is `$ANTHROPIC_API_KEY`, while on Google Cloud it is the gcloud token.